**Q: Since `anthropic_workspace` and `anthropic_beta_workspace` manage the same workspace, I figured I could just edit the type name in my `resource` block and apply. That works, doesn't it?**

It doesn't. In the Anthropic Terraform provider, changing only the type in the `resource` block does not move the workspace to the new type. What happens depends on `deletion_protection`, the argument that makes Terraform refuse to destroy or replace a workspace. While it is on, the plan fails. When it is off, Terraform archives your existing workspace and creates another one.

To keep the same workspace, add a `removed` block with `lifecycle { destroy = false }` for the old address and an `import` block for the new one. Before Terraform 1.7, use `terraform state rm` and `terraform import` instead.